**Which MCP tunnel traffic uses the forward proxy**

Connections to Anthropic are the only traffic that a Claude Enterprise MCP tunnel stack sends through a forward proxy, so `NO_PROXY` has no job to do. `HTTP_PROXY` must remain unset. Where the forward proxy demands credentials, the preferred arrangement is a rule admitting the tunnel stack without them. One variable remains to fill in for the `setup` and `tunnel-client` Docker Compose services, with an address whose scheme is `http://`: `HTTPS_PROXY`.